Showing the real product whenever possible, instead of slides, is the recommended way to present work to stakeholders, since slides do not count as a demo. The demonstration comes second in a five-part agenda: context precedes it, and metrics, feedback and next steps follow, with the last part including the timing of the next review. The aim is to display progress, collect input and get people aligned. Anthropic's product-management plugin describes this meeting, the stakeholder review / demo, in its stakeholder-update skill.